# Letting Claude Code edit files without approving each change

Some developers are happy for Claude Code to change files freely but want to be consulted on other actions. One permission mode fits that preference: edits proceed unprompted, while three kinds of action continue to need your approval, namely shell commands, network calls, and anything that reaches outside the working directory. Those who want stricter oversight should remain in default mode. The mode that skips edit prompts is called `acceptEdits`.